# Test plan: cases a Security posture comparison job should pass

This plan covers a job that compares stored Claude Compliance API attestation activities (from the Activity Feed) with entries from the Security posture endpoint.

## Joining the two sources

1. The response's `organization_id` joins to the activity's `organization_uuid`. A fixture whose activity has an `org_`-prefixed `organization_id` must not be joined on that field.
2. `controls[].id` joins to `control`, except that an activity naming `mdm_cowork_required_organization` counts for `mdm_chat_required_organization`.
3. Where the response shows an attestation, `attestation.attested_at` equals the `created_at` of the newest `attested`, `changed`, or `renewed` activity. Give the test one instant in two text forms; it must pass, because the values are compared as times.

## Filtering

4. An activity whose `action` is outside `attested`, `changed`, `renewed`, `cleared`, and `lapsed` is excluded from the whole check. Two activities with the same unfamiliar `action` raise a single review flag.

## Inputs that must give Match

| Newest stored activity | Response entry |
| --- | --- |
| `attested`, `changed`, or `renewed` | Equal times, `state` `in_force`, and a `status` that pairs with the activity's (such as `attested_completed` with `completed`) |
| The same | The same, with `state` `null`, which is read as `in_force` |
| `cleared` | `attestation` `null` |
| `lapsed` with `completed` or `control_failed` | `attestation` `null` |
| `lapsed` with `accepted_risk` | `attestation` `null`, or the earlier activity's time with `state` `check_passing` or `setting_changed` |
| None | `attestation` `null` |

## Inputs that must not give Match

5. A `cleared` activity, or no activity, against a `null` attestation where `status` is `failed` and `current_value` is `null`. The expected verdict is Look into.